**A colleague told me that Claude's WordPress plugin only touches page content and has nothing for domains or DNS. True?**

Your colleague is mistaken. The WordPress plugin's listing in the Claude marketplace names connecting a domain as one of the things you can do on an existing site, and its tool list includes eight domain tools:

```
wpcom-attach-domain-to-site
wpcom-detach-domain-from-site
wpcom-domain-details
wpcom-domain-dns-public-check
wpcom-domain-dns-records
wpcom-domain-forwarding-delete
wpcom-domain-forwarding-list
wpcom-domain-forwarding-save
```

Going by their names, two of them attach a domain to a site or detach it, one concerns domain details, two concern DNS, and three delete, list or save domain forwarding.